**Can any Anthropic API key call the Claude Tag domain endpoints?**

*I have a regular API key that I use for model calls. Can I reuse it to manage which domains Claude Tag can reach?*

The domain endpoints call for a different kind of key: send an Enterprise Admin API key, together with the Claude Tag API headers. The Claude Tag API is in beta and is open only to Claude Enterprise organizations, so first check that your organization is one. Its beta header value is `experimental-claude-tag-2026-10-21`. These requirements cover every request that works with a Bundle's domain entries, which are the allow and block rules that select requests by host, port, method and path. That includes reads as well as adding, updating and deleting entries.